**We run an LLM gateway in front of Claude Code. One prompt from a user turns into several requests on our side. Is there a way to tie them together?**

There is, starting with Claude Code 2.1.283. That release added a header named `x-claude-code-prompt-id` to the gateway hint headers, and its purpose is to let an LLM gateway group the requests that serve a single user prompt. The header is opt-in, so you have to switch it on by setting an environment variable:

```
CLAUDE_CODE_GATEWAY_HINT_HEADERS=1
```

With that set, your gateway can use `x-claude-code-prompt-id` to collect the requests that belong to the same prompt.